Before recommending a new tool to her twelve reps, Hannah, a sales operations lead, wants to know exactly which parts of the prospecting routine it covers when the starting point is a company browsing their website.

The Leadfeeder plugin for Claude contains six skills, which cover the work from first signal to saved account:

- Getting Started (`a-getting-started`) runs a 30-second readiness check.
- Daily Visitor Brief (`daily-visitor-brief`) surfaces the high-intent accounts on the site.
- Visitor Company Brief (`visitor-company-brief`) researches a company that visited.
- Find My Buyer (`find-my-buyer`) finds the right contacts there.
- Outreach Companion (`outreach-companion`) helps personalise outreach.
- Add to Pipeline (`add-to-pipeline`) adds companies to Leadfeeder lists.

Hannah's reps do not have to choose among the six, because they describe what they want and Claude picks the right skill.